Five kinds of work were put forward as uses for connecting Claude 3 models to outside tools. Unstructured text could yield structured data, and a request in natural language could become a structured API call. Questions could be answered from database searches or web APIs, simple tasks automated through software APIs, and granular tasks handled by orchestrating multiple fast Claude subagents. Anthropic published this list on May 30, 2024, in its announcement that tool use was generally available.